A freelance copywriter browsing the Claude marketplace sees a translation plugin and wonders whether it suits someone like her, who has never used any translation management system. Her friend, an engineer whose team ships in twelve languages through Smartling, is asking himself the same question.

The Smartling plugin's listing names its audience: localization managers, project managers and engineers who are already working in Smartling, the cloud-based translation management platform. It is meant for those who want fast answers or bulk actions without leaving their AI assistant. The listing's examples are checking a job's status, triaging quality issues, pulling a report and getting an instant translation. The engineer matches that description, since his team's work already sits in Smartling. The copywriter, with no work in Smartling, falls outside the audience that the listing describes.